A developer building an invoice importer asks Claude for JSON that follows a fixed schema, then parses every reply straight away. Most days it works, but now and then the parser crashes or a row arrives half filled.

The missing step is a check on `stop_reason`, the response field that says why Claude stopped generating. With structured outputs on the Claude API, JSON output should be parsed only when `stop_reason` is `end_turn`. The input of a strict tool (one with `strict: true`) should be parsed only when it is `tool_use`. Under any other stop reason, the output might not match the schema.

In Python, with `response` returned by `client.messages.create`:

```python
if response.stop_reason == "end_turn":
    texts = [block.text for block in response.content if block.type == "text"]
    invoice = json.loads(texts[-1])
else:
    print(f"No usable output: {response.stop_reason}")
```